Sometimes the only way to resume a capped Claude Managed Agents session is to give up its cap permanently. That happens when the running session's usage comes to include a model without a list price: budget changes are rejected, removal is what resumes work, and a removed budget cannot be added back. The same limit shows up at creation as a 400 when the agent, a roster agent or the advisor's model is unpriced. Session budgets need a list price for every model involved.